**One of my agent's tools sends emails to customers, the others just work inside the sandbox. How should approvals be set up in Claude Managed Agents?**

Approval is configured per tool with `permission_policy` (`permissionPolicy` in Java and PHP, `PermissionPolicy` in C# and Go). In Claude Managed Agents (beta), `auto` is the recommended policy for most tools.

Switch a tool to `always_ask` when either of two conditions holds: you cannot undo the changes it makes outside the sandbox, or text relayed from an end user should not be enough on its own to make it run. A sent email can't be taken back, so your email tool meets the first condition and belongs on `always_ask`. Test each remaining tool against both conditions before leaving it on `auto`.